Before relying on an SDK-level retry after a refusal, check the model ID in use. The only Haiku entry is `claude-haiku-5-5`, and the Sonnet entries are `claude-sonnet-5-5` and `claude-sonnet-5-6`. Opus is covered by `claude-opus-5`, `claude-opus-5-5` and `claude-opus-5-6`, Mythos by `claude-mythos-5`, `claude-mythos-5-1` and `claude-mythos-5-2`, and Fable by `claude-fable-5`, `claude-fable-5-1` and `claude-fable-5-2`. These twelve Claude models support client-side fallback, which is in beta.